**Paying for paragraphs when a line would do**

Hassan's furniture store sends product reviews to the Claude API for a short summary. Back come long write-ups that his code trims to two lines, after he has paid for all of it.

Output token management reduces the cost of long visible responses, in three parts. First, specify the output shape with an example in the prompt. Second, set `max_tokens` as a backstop, leaving the example to do the shaping. Third, use a stop-sequence sentinel for early exits: a marker string, set as a stop sequence, that the model writes when there is nothing more to say. His prompt could read:

```
Reply in exactly this shape:
Sentiment: positive
Summary: Sturdy table, slow delivery.
If the review says nothing about the product, reply NO_CONTENT.
```

Here `NO_CONTENT` is his own sentinel. Output constraints cost quality when overshot, so Hassan should check them against his eval.